**We sort our secrets into "routine" and "tightly held." Where does an Enterprise Admin API key with `write:claude_tag` belong? It only edits settings, as far as I can tell.**

Put it in the tightly held group. Those settings include domain entries, the allow and block rules in a Claude Tag Bundle that control which hosts Claude can reach over the network. Through the Claude Tag API (beta, Claude Enterprise organizations only), a key with `write:claude_tag` can allow additional hosts and delete block entries, no matter who added them. The exception is a read-only entry, which the API can't update or delete. Anyone holding the key can therefore widen Claude's network access, so limit who has it. Reading entries for an audit uses a different scope, `read:claude_tag`.